`make deploy-infra` is run twice in the LEARNINGS.md checklist for new forks of Anthropic's archived riv2025-long-horizon-coding-agent-demo. The first pass sets `AGENTCORE_ROLE_NAME` to an empty string. The deployer then creates the AgentCore execution role manually, giving it a Bedrock trust policy. The second pass runs the same target with no override.

```bash
# First pass
make deploy-infra AGENTCORE_ROLE_NAME=""
# Create the AgentCore execution role manually with Bedrock trust policy
# Second pass
make deploy-infra
```